The `organization_id` query parameter tells a Claude Enterprise Plugins API `GET` request which linked organization (one under the same parent) to read:

```
GET /v1/organizations/plugins?organization_id={organization_id}
```

Its value is the organization UUID shown in claude.ai's settings, and the `org_`-prefixed form is accepted as well. When it is omitted, the key reads the organization it was created in, and a key with no organization of its own always has to send it. Writes do not accept it. Reading a linked organization takes a `read:org_audit` or `read:compliance_org_data` key created for all linked organizations.